**Q: Tried to use voice in Claude Code on my company account and got "not available." Same with remote control. Is my install broken? Should I reinstall?**

A broken install is probably not the cause. Several Claude Code capabilities are off by default: sandboxing, remote control, scheduled cloud jobs and voice. Your organization's policy may also disable them. When a command or flag returns "not available," the likely explanation is that your admin has not enabled that capability for your workspace, so the admin is the person to ask about voice and remote control. Meanwhile, `/help` shows what your session does have available.